**Worked example: turn and budget limits with streaming input in the Claude Agent SDK (TypeScript)**

An application streams user messages into one long conversation and sets two limits:

```typescript
const options = {
  maxTurns: 10,
  maxBudgetUsd: 2,
};
```

`maxTurns` caps the number of turns, and `maxBudgetUsd` is the estimated spend at which the loop stops. Both default to no limit. The Python names are `max_turns` and `max_budget_usd`.

**Message 1: "Refactor the auth module."** While Claude works, the user sends message 2, "Update the tests too," which waits in the queue. The work reaches the max-turns limit, and the SDK returns a `ResultMessage` with subtype `error_max_turns`. Suppose spend so far is $1.20.

**Message 2.** It was still queued when the turn ended at the limit, so Claude Code did not add it to that turn's last model call. Claude Code now starts a new turn for it, and the max-turns count begins again. The budget total does not begin again: it carries on from $1.20. Spend reaches $2 during this work, and the result has subtype `error_max_budget_usd`.

**Message 3: "Summarize the changes."** The conversation's spend has already reached `maxBudgetUsd`, so this message ends with `error_max_budget_usd` too, as does any later message in the same conversation.

**Recovery.** A `/clear` starts the budget over.

| Limit | Across streamed messages |
| :- | :- |
| `maxTurns` | Count starts over for the queued message's new turn |
| `maxBudgetUsd` | Total keeps accumulating until `/clear` |